**Finding the right Okta issuer for Claude Desktop**

An Okta address ending in `/.well-known/openid-configuration` is the **Metadata URI**, and it is the wrong value to give Claude Desktop as an issuer. It does help you find the right one: open it in a browser, and the JSON response has an `"issuer"` field to copy. Expect `https://YOUR_ORG.okta.com`, or `https://YOUR_ORG.okta.com/oauth2/AUTH_SERVER_ID` when a custom Okta authorization server is in use. That value belongs in **Issuer URL** under **Gateway SSO IdP (OIDC)**, the LLM gateway sign-on settings, alongside the Okta client ID and a **Redirect port** equal to the port registered in Okta.